A chief operating officer at a sporting goods retailer is setting up a dedicated AI team. The easiest option is to staff it entirely from IT and leave reporting lines to be settled later. He wants to check that plan before announcing it.

Anthropic's Enterprise AI Transformation Guide for Retail advises on how to structure such a team, which it calls a center of excellence: a specialized group that sustains and expands AI capabilities. The guide recommends two design features, clear accountability and cross-functional representation. The reason it gives for cross-functional representation is that it prevents siloed thinking. Measured against that advice, the COO's plan needs defined ownership from the start and members drawn from several functions rather than one.